**Switching the Claude Console to Dark, Light, or System**

To get Dark in the Claude Console, a user picks Dark under Appearance, and the same list is where Light or System is chosen instead. Reaching that list takes two earlier actions: signing in to the Console account, then navigating to platform.claude.com/settings/general. This sequence of login, general settings page, and Appearance selection is the procedure for changing the Console color mode.